Running analyses, searching databases and keeping a trace of each step between data wrangling and publication are the jobs that Anthropic assigns to its workbench for rigorous scientific research. Scientists on the Claude Team plan for scientists get this workbench with a Standard seat, alongside Claude Code and Cowork. The product's name is Claude Science.